Anthropic's prompt cache duration measurements for Claude came from a small agent that triages bug reports, with pauses inserted before some turns to stand in for a person's delay. Accuracy remained within run-to-run noise at each setting measured. The figures for keep-alive requests, extra calls that hold the 5-minute cache open, were produced on Claude Opus 5.5 and Claude Sonnet 5.5 using `max_tokens: 1`. A request with `max_tokens: 0` also refreshed an existing entry on Claude Fable 5.1, Opus 5.5, Sonnet 5.5 and Claude Haiku 5.5.